# Runbook: retiring a custom Agent Skill

**Applies to:** custom Agent Skills (uploaded folders of instructions, scripts and resources for Claude) managed through the Skills API on the Claude API.

**Step 1: find out which shape your client receives.** The Skills API has left beta and works with no beta header. A client that still sends `skills-2025-10-02` keeps functioning and keeps beta behavior until the header is removed, and nothing forces that removal. Earlier SDK releases send the header from `client.beta.skills` even when no beta names are passed. The delete rules depend on the answer.

**Step 2: record the versions that exist.** Without the header, the versions list arrives newest first as `{ data, next_page }`, 20 items by default, with `limit` accepting 1 to 1,000. With the header, it arrives oldest first as `{ data, has_more, next_page }`. Never carry a page cursor from one shape to the other, since it is not valid there.

**Step 3: delete.** In the Python SDK on the current API:

```python
client = anthropic.Anthropic()

client.skills.delete(skill_id="skill_01AbCdEfGhIjKlMnOpQrStUv")
```

That one call removes the Skill and all of its versions. Under the beta header, deleting a Skill returns a 400 error while any version remains.

**Do not empty the Skill first on the current API.** A beta-era routine might delete versions one at a time and the Skill last, because the beta permitted deleting the only version and left a Skill with none. Without the header, deleting the only version returns a 400 error. Delete the whole Skill if it is being retired, or upload a replacement version first if only that version must go.